A grocery delivery service routes its shopping assistant between two models: Claude Sonnet 5.6 for most chats and Claude Fable 5.2 for others. Shoppers sometimes ask how much children's cough syrup to give, so a developer wrote a short paraphrase of Anthropic's dosing advice and shared it across both routes.

That shortcut departs from how the medication dosing block is meant to be used. The block, a `<medical_guidance>` passage for the system prompt, has Claude report a child's over-the-counter dose from the product label, and it comes in versions by model. Claude Fable 5.2, Claude Opus 5.6 and Claude Sonnet 5.6 each have their own, and the wording differs.

Developers should copy the block for the model their application calls, exactly as written. Here that means deleting the paraphrase, then putting the Claude Sonnet 5.6 block on one route and the Claude Fable 5.2 block on the other.